**What shapes the `input` in a `tool_use` block**

In a Claude API response, a call to a client tool (one your own code runs) looks like this:

```json
{"type": "tool_use", "id": "toolu_01D7FLrfh4GYq7yT1ULFeyMV", "name": "get_stock_price", "input": {"ticker": "^GSPC"}}
```

The structure of `input` comes from a JSON schema that the developer writes in the tool's entry in the `tools` array, under the key `input_schema`. That entry also gives the tool its `name` and can include a `description`, which is optional though strongly recommended.